**How far to squeeze a test-writing agent**

A robotics company has a Claude API agent write unit tests for its firmware. After a modest token allowance cut costs nicely, a manager suggests halving it, then halving it again.

The allowance is a task budget, a beta feature, not offered on every current model, that Claude sees and paces itself against. Anthropic's measurements on coding show why the first cut looked good: as the budget tightened, pass rate slipped a few points while cost per task dropped by a much larger share. They also show the catch, which is that the price in pass rate grows as the budget gets tighter. Very tight budgets can even produce refusal-like behavior.

Those measurements give direction only. The team should tighten one step at a time against its own eval, reading pass rate beside cost per completed task, and keep or revert each step.